The competitive-brief skill in Anthropic's Marketing plugin describes a competitor's content strategy through its blog frequency and topics, the content types it produces, its social media approach, its thought leadership themes and the SEO terms it appears to target. The weaknesses part of the same profile covers gaps in messaging or positioning, areas where the competitor is vulnerable, and customer complaint themes taken from reviews.